A Ruby developer building an auto-parts catalog tool on AWS has this call working and a wish list beside it: machine-readable answers, references back to manuals, reuse of a long prompt, and desktop control.

```ruby
require "anthropic"

client = Anthropic::BedrockMantleClient.new(aws_region: "us-east-1")

message = client.messages.create(
  model: "anthropic.claude-opus-5-5",
  max_tokens: 1024,
  messages: [{role: "user", content: "Hello, Claude"}]
)
```

The call to Claude Opus 5.5 goes to the Messages API at `/anthropic/v1/messages` on `bedrock-mantle` (Claude in Amazon Bedrock). That endpoint supports every item on the list, through structured outputs, citations, prompt caching, and the Computer use tool. Thinking is supported as well. Tool use also includes the Bash, Browser use, Memory, and Text editor tools. Resumable Messages is available on this endpoint in beta.